**I'm writing my first MCP client by hand. What do I send to find out which tools a server offers, and what comes back?**

Send a JSON-RPC `tools/list` request. In Model Context Protocol (MCP) version 2026-07-28 this operation supports both pagination and caching:

```json
{
  "jsonrpc": "2.0",
  "id": 1,
  "method": "tools/list",
  "params": {
    "cursor": "optional-cursor-value"
  }
}
```

The snippet omits the `_meta` request metadata for brevity; a real request MUST carry its required fields. In the specification's sample reply, the `result` object holds `"resultType": "complete"`, a `tools` array with the tool definitions, `"nextCursor": "next-page-cursor"`, `"ttlMs": 300000` and `"cacheScope": "public"`. Those are the example's values, so read what your server actually returns.